**I'm moving my personal Claude account into my company's Enterprise organization next week. My custom skills will come along automatically, I assume?**

They won't. Custom skills, meaning the ones you created for your own workflows, don't move when a personal Claude account is migrated to a Team or Enterprise organization.

Download every custom skill you want to keep before you migrate. In claude.ai or the Claude desktop app, open the skill from your skills list, open the menu at the top of its page, and select **Download**. That leaves you with a copy you can upload again.